The secretary of an amateur rowing club tracks boat repairs on paper. He can explain exactly what a repair log should do, but he cannot write code or set up a database.

Caffeine, a connector in the Claude marketplace, is an AI app builder for on-demand app creation. According to its listing, the user describes the software in plain language, and Claude and Caffeine build and ship it. What comes out is a complete full-stack web app, hosted in one place, with no servers or databases to set up. For the secretary, the work would be explaining the log in ordinary words: which boat, what broke, who fixed it. The building and hosting fall to Claude and Caffeine. He would need a caffeine.ai account to use the connector.